An engineer maintaining a language-tutoring app compares two consecutive Claude API request bodies to learn why lessons cost more than expected. Every pair shows a difference in the middle of the conversation: one block carried this field in the earlier request and lacks it in the later one.

```json
"cache_control": {"type": "ephemeral"}
```

That difference is a false lead. The field is the prompt caching breakpoint marker, and in a multi-turn chat it moves to the newest turn each time, so adjacent requests always disagree about where it sits. Moving it does not invalidate anything: blocks that were marked earlier are still cache hits.

Strip all `cache_control` markers from both payloads before running the diff. The first divergence that remains within the portion the two requests should share is the real invalidation point.